Reaching a Git host from self-hosted Claude Managed Agents depends on your network allowing the server to connect to that host with nothing in between. The server relays the agent's Git traffic and opens the connection directly. If you expected those requests to follow your proxy configuration, they won't, because Git traffic doesn't use `HTTPS_PROXY`.